**If I ask Claude, with the Zoom plugin installed, how to move an old JWT app to Server-to-Server OAuth, what is it set up to cover?**

The partner-built Zoom plugin in Anthropic's knowledge-work-plugins repository gives Claude an answer pattern for this in its rest-api skill. The pattern has two parts. First, Claude is told to explain that the Zoom Marketplace JWT app type is deprecated for the REST API. Second, it is told to show the token request and where to store and refresh tokens server-side. The pattern applies to migration questions from the forums, including the one about what `grant_type=account_credentials` and `account_id` are.